`event_start` opens a preview of a buffered event (the final, complete event) in the Claude Managed Agents event stream on Amazon Bedrock (beta). It carries only the previewed event's type and id. Zero or more `event_delta` events with the same event id follow, normally concluded by the buffered event carrying that id. Both preview events are sent only on stream connections that opt in via `event_deltas`, and they never appear in event history.

```
GET /anthropic/v1/sessions/{session_id}/events/stream?event_deltas[]=agent.message
```